**Q: I've coded for years, and I'd assume a firm like Headstart works with Claude through an AI-integrated code editor. Is that how Nicole Hedley does it?**

No. In Anthropic's case study on Headstart, co-founder Nicole Hedley has access to AI-integrated code editors but consistently picks Claude's native interface. "I find it so much easier and faster to use through the Claude UX than through a code editor," she said. UX here means user experience, and on that she added: "I much prefer Anthropic's UX. I think it's great." The case study names three things that make Claude her go-to tool: the ability to work with individual files, easy copy-paste, and Claude's responsiveness.